To reproduce lost reasoning in a construction-estimating assistant, an agency developer builds test requests from the client's database models and replays them against the Claude API with the agency's own key. Both choices spoil the test.

Preserved thinking checks that the conversation before a replayed `thinking` block is unchanged. A capture rebuilt from ORM or domain objects hides the re-serialization that the check catches, so the requests should be captured at the HTTP layer, as the assistant actually sent them.

The key matters as well. A capture produced by another organization still gets its blocks dropped, but the drop is not diagnosed and teaches nothing about the assistant's code. The developer needs the replay to run with a key from the client organization that produced the capture.